Sofia manages a product team and is skeptical of letting an AI mark another AI's work. She wants to see a worked case before freeing her analysts from reviewing answers manually.

The Claude Cookbook recipe "Building evals" (March 3, 2024) contains one. Its example eval had three open-ended questions: designing a workout, sending an email to Jane, and naming the 2024 Super Bowl winner. Each came with written criteria for a correct response. With model-based grading, where Claude judged each output against those criteria, the run printed `Score: 66.66666666666666%`, or about 66.67%. The recipe presented this result as the Claude-based grader analyzing and grading the responses with a high level of accuracy while saving human time. It also cautions that the only way to know whether such a grader works for a given task is to try it and read samples, which Sofia's team should do on their own questions.